Owen, a sighted team lead, is pairing for an afternoon with a contractor who uses VoiceOver. They will share Owen's laptop, and he wants Claude Code's output to be readable aloud during that one sitting without changing how it looks tomorrow.

A command-line flag suits this case. Claude Code's screen reader mode replaces boxes, animations and in-place redraws with labeled plain-text lines read in order, and the flag turns it on for one session:

```bash
claude --ax-screen-reader
```

The first line Claude Code prints confirms it: `[Screen Reader Mode: on via flag]`. To go back to the visual interface, Owen starts Claude Code without the flag. The other two methods, the `CLAUDE_AX_SCREEN_READER` environment variable and the `axScreenReader` setting, cover a whole shell or the whole machine, which is more than he needs.